**Q: The `/code-review` skill in Anthropic's Engineering plugin only hunts for bugs and security holes, doesn't it? I figured naming and duplication would still be entirely on me.**

It covers those too. The code-review skill in the Engineering plugin, from the anthropics/knowledge-work-plugins repository, has a maintainability dimension in addition to security, performance and correctness. Maintainability has five items: naming clarity, single responsibility, duplication, test coverage, and documentation for non-obvious logic. So the two concerns you mention, naming and duplication, are both on the list. On test coverage, the skill's tips recommend including your tests with the change so that their coverage and quality get checked as well.